Priya builds a recipe app on her Mac and works with Claude in Claude Code Desktop. Claude used to compile the project and launch it beside the conversation, but after she tightened the security options in her project settings, it refuses to build, refuses to launch, and won't open her deep link.

The cause is the combination of Bash sandboxing and strict sandbox mode. The iOS Simulator pane, a public beta feature of Claude Code Desktop on macOS, gives Claude tools for controlling a simulated iPhone or iPad. When both of those sandbox options are on in user, project, or local settings, the simulator tools refuse three actions: building the app, running it, and opening a URL on the device. Each of them would execute on the Mac outside the sandbox, so they are blocked. Priya should look at all three settings levels, since any of them can turn the options on.